**Picking up a paused, stopped, or failed workflow**

A Claude Code dynamic workflow that failed, or that you paused or stopped, doesn't have to be abandoned. Its agents must have exited first, since Claude Code refuses the resume until then. When the progress view's footer offers no resume key, the route is to have Claude relaunch the workflow from the same script. Otherwise, open the run in `/workflows` and press `p`.